The finance lead at a regional logistics firm has been asked for a single number linking the company's spending on AI tools to better results. He has tried several reports and none of them makes the connection hold up.

Anthropic's article on how Slack builds human-agent teams, meaning teams where people and AI agents share the work, addresses his frustration directly. It advises leaders to be ready to use their own judgment, because there is no clean way to prove that how people use these tools leads to better business results. Jaime DeLanghe, Slack's Chief Product Officer, said that connecting the two still takes "a lot of leaps of faith." The article adds that no dashboard or usage stat will supply that proof.

Following this advice, he stops searching for the one figure that settles the matter and presents his own assessment, labeled plainly as judgment.